**Code review: calling Claude and parsing a moderation verdict (Python SDK)**

The change under review is the second half of a content moderation function. It sends `assessment_prompt`, a string holding the user's message and the unsafe category definitions, to the Claude API through the SDK's `client` object, then reads the verdict.

```python
response = client.messages.create(
    model="claude-haiku-4-5-20251001",
    max_tokens=200,
    messages=[{"role": "user", "content": assessment_prompt}],
)

text_block = next(block for block in response.content if block.type == "text")
assessment = json.loads(text_block.text)

contains_violation = assessment["violation"]
violated_categories = assessment.get("categories", []) if contains_violation else []
explanation = assessment.get("explanation") if contains_violation else None
```

**Model and limit: approved.** The request matches Anthropic's definitions-based moderation example, which picks this Haiku model to keep costs lower and caps output at 200 tokens.

**Block selection: approved.** The `next(...)` expression returns the first content block whose `type` is `"text"`, and `json.loads` is applied to that block's `text`.

**Defaults: approved.** `violation` is read directly. `categories` and `explanation` are fetched with `.get` and only when a violation exists; a clean message yields `[]` and `None`. This fits a prompt that makes `explanation` conditional.

**Prompt contract: please confirm.** The parsing depends on wording outside this diff. The prompt should wrap content in `<message>` tags and definitions in `<categories>` tags, remind Claude to remember every category and definition, ask for ONLY a JSON object with those three fields, and forbid markdown and code fences.

**Follow-up requested.** Pass `explanation` on to the person whose input was blocked. Production moderation should tell users why their message was flagged and how to rephrase it, and this field is the means for that feedback.